With Claude Platform on AWS, an AWS account becomes the entry point to the full Anthropic platform: the Messages API, Agent Skills, code execution and beta features, subject to some feature limitations. The arrangement is a commercial integration. Claude models run on Anthropic-managed infrastructure, while AWS contributes the authentication layer (SigV4 or API key), IAM-based access control, and billing integration through AWS Marketplace.